**I figured the "quick draft" option is quick because Claude skips the standards lookups until I approve it. True?**

No, the lookups come first. Anthropic's k12-lesson-plan-creation skill says the draft is built on Steps 2–3 and never replaces them. Before sketching anything, Claude has to run Step 2 (Ground in standards) completely, making every Knowledge Graph call exactly as written, and then Step 3 (Build the lesson). A draft sketched without that Step 2 grounding is a critical failure, the same one as skipping the Learning Commons Knowledge Graph on a full build. What the draft leaves out is the documents: it is chat text only, and the documents are made at Step 5 after the teacher approves.